Which fields exist, which are required or optional, and what the defaults are must be settled when a Claude Code plugin includes user settings. A Model Context Protocol (MCP) integration raises other questions: what server type, what authentication, and which tools. For hooks, which automate responses to events, the open points are the events, whether the hook is prompt- or command-based, and the validation criteria. Claude is told to check for these gaps in Phase 3, Detailed Design & Clarifying Questions, of plugin-dev's `/plugin-dev:create-plugin` command.